# Questions and answers on the assistant-ui × Claude Managed Agents quickstart

**Which versions does the app need?**
The quickstart, a Next.js chat app in anthropics/claude-quickstarts, requires Node 22+, version 1.0 or later of `@anthropic-ai/sdk`, and version 0.14.27 or later of `@assistant-ui/react`.

**Why is there a minimum for `@assistant-ui/react`?**
The app relies on that package's `defineToolkit`/`Tools` API and on approvals on `useExternalStoreRuntime`.

**How do the agent and its environment get created?**
A one-time command, `ant apply --yes agents environments`, provisions both into `claude-lock.json`. It calls for ant 2.0 or later.

**Is an API key in `.env` enough for that command?**
No, because the command does not read `.env`. Either run `ant auth login` or export `ANTHROPIC_API_KEY`.

**What is `--yes` for?**
The project's CLAUDE.md is addressed to Claude, which has no terminal in which to answer the command's prompt, so the flag is included.

**What should the SDK client be called?**
CLAUDE.md says to name it `client` in code and in docs, as in `const client = new Anthropic()`.

**Can the product name be shortened?**
CLAUDE.md bans the "CMA" acronym. Write "Managed Agents" or "Claude Managed Agents", and keep the name spelled out in identifiers and file names as well.